**How to pull deletion activity for Claude project documents and files**

The Compliance API endpoint `GET /v1/compliance/activities` accepts an `activity_types[]` filter, which can't be combined with `exclude_activity_types[]`. To review deletions in Claude projects, request the five types below and keep paging until `has_more` is `false`.

```
claude_project_document_deleted
claude_project_document_deletion_failed
claude_project_file_deleted
claude_project_file_deletion_failed
claude_project_file_bulk_deletion_audit_truncated
```

**Step 1: list completed deletions.** A `claude_project_document_deleted` record names the project that lost the document in `claude_project_id`. Leave `filename` out of your output for this type, because it is deprecated and no longer filled in, and a deleted document's name can't be looked up. For files, `claude_project_file_deleted` always supplies both `claude_file_id` and `claude_project_id`.

**Step 2: list failed requests.** The type `claude_project_document_deletion_failed` marks a document deletion request that failed. The targeted project is always given in `claude_project_id`. The `claude_project_document_id` field, with values such as "claude_proj_doc_01HX...", may be missing or null, and so may `filename`, which holds the document's name when it is known. The matching type for a failed file deletion is `claude_project_file_deletion_failed`.

**Step 3: look for gaps in bulk requests.** When a bulk file deletion fails and the request named more files than the audit log recorded individually, the feed adds `claude_project_file_bulk_deletion_audit_truncated`. Read `claude_project_id` for the project, `requested_count` for the total number of files the request asked to delete, and `audited_count` for how many of them got their own audit record.